The Claude Console takes over several administrative jobs on Claude Models on Google Cloud (Anthropic managed), because most Admin API endpoints are not offered on that platform. Workspaces are managed in the Console. Customer-managed encryption keys (CMEK) are handled there too, through all three steps of registering a key, verifying it and attaching it.